**What comes back after I update a workspace's rate limits on the Claude API?**

Set Workspace Rate Limits (`POST /v1/organizations/workspaces/{workspace_id}/rate_limits/{rate_limit_id}`, beta organization API) returns a `BetaWorkspaceRateLimit` object: the targeted group's entry with your request applied. Its shape matches what `GET /v1/organizations/workspaces/{workspace_id}/rate_limits` returns. An example 200 response with placeholder values:

```json
{
  "group": {
    "id": "id",
    "display_name": "display_name",
    "type": "model_group"
  },
  "limits": [
    {
      "org_limit": 0,
      "source": {
        "type": "workspace"
      },
      "type": "type",
      "value": 0
    }
  ],
  "models": [
    "string"
  ],
  "rate_limit_id": "rate_limit_id",
  "type": "workspace_rate_limit",
  "workspace_id": "workspace_id"
}
```

Each item in `limits` carries `org_limit`, `source`, `type` and `value`. The top-level `type` is `workspace_rate_limit`.